**Our organization has Inference hooks turned on. Is using message threads just a matter of adding the beta header?**

The header won't be enough in your case. Message Threads, the beta feature enabled on the Claude Messages API with `message-threads-2026-08-12`, is not supported for organizations that have Inference hooks enabled. The same restriction covers organizations with HIPAA readiness enabled, and either setting alone rules threads out.

The limit depends on the organization, so reshaping an individual request doesn't get around it. Omit the `thread` field and send the whole conversation, with `system` and `tools`, on every `POST /v1/messages` call. You give up the smaller follow-up requests that a thread allows, while pricing and rate limits are the same with or without one.